**Delete Service Account Workspace Member and the implicit default-workspace membership**

Delete Service Account Workspace Member in the Claude API normally removes a service account from a workspace, but it does nothing when aimed at the account's implicit membership in the default workspace. Such a DELETE returns HTTP 200, yet it is a no-op and the membership persists. A 200 status from this endpoint is consequently not proof that the service account has left the workspace named in the request.